`cc-plugin-easel` requires that you sign in to Claude Code with a claude.ai subscription. It is Claude Code's built-in charts mod, a plugin that gives Claude a tool for drawing charts and can also chart MCP results automatically when they arrive in a supported time-series format, such as a Prometheus range query result. Sign-in is one requirement among several: the mod also needs Claude Code v2.1.321 or later (v2.1.326 or later on Team and Enterprise) and macOS or Linux outside WSL.